Replacing an `anthropic_beta_claude_tag_slack_channel` in Terraform, by changing its `slack` argument, gives the new channel none of the old one's sessions or memory. Configuration invisible to Terraform, such as the list of plugins, isn't copied either. Because the old channel's removal can't be undone, open it in claude.ai before the apply to review that configuration, and export any transcripts you must keep. Transcripts identify the channel by its agent ID. The Claude Tag API is a beta for Claude Enterprise organizations only.